**Six folders, six Managed Agents resource types**

A repo with folders named `agents/`, `environments/`, `skills/`, `memory_stores/`, `vaults/` and `deployments/` follows the typical layout for version-controlled Managed Agents. Each folder matches one resource type on the Claude API: agent, environment, skill, memory store, vault or deployment. Inside, a single file describes a single resource, while a skill takes up a whole directory. The tool that reads these definitions and syncs them is `ant apply`, part of Anthropic's `ant` CLI, and it calls for version 2.18.0 or newer.